**Offline access for customers who are already linked**

**Offline access** is a setting on a Linked billing app's **Permissions** tab in the Claude Console. It lets the app ask for the `offline_access` scope and so receive refresh tokens, which get new access tokens without asking the customer again. For a customer who is already linked:

1. Turn on **Offline access**.
2. Have the customer approve again (the same approval, without unlinking first), asking for the scopes `billing:attribution offline_access`.
3. Replace the stored connection ID with the new one that the code exchange returns.

Linked billing is a beta feature of Claude Platform OAuth.